**Self-issued server certificates on Claude Enterprise MCP tunnels**

An MCP tunnel in Claude Enterprise can use your own certificates, meaning server certificates that you issue yourself. With this option, renewal is your responsibility. No job renews a server certificate that you issued, and requests fail once it expires, so replace it ahead of its expiry date. The other case is a server certificate issued by the tunnel's setup component. There, your task is to check that renewal runs.